The text of a dynamic workflow is unnecessary for routine monitoring in Claude Managed Agents (beta). A dynamic workflow is the plan an agent writes for a workflow run, and reading it takes a paid turn in the session. Following a run does not require that text, and neither does reporting the run's result or its cost, so the turn can be skipped for those purposes.